A data engineer's automatic safety check in Claude Code keeps stopping a command she expected to go through. She reads the session record from top to bottom and still cannot tell what triggered the refusal. Her check is a hook, a custom shell command that Claude Code runs when a chosen event occurs, and the record is the session's JSONL transcript file. According to Anthropic's December 11, 2025 article on configuring hooks, transcripts "will show what Claude did, but not why your hook took the action to approve or block something." For hook-specific debugging, the article recommends adding logging to the hook scripts themselves. She can write log lines inside her own script, or use a small bash wrapper like the article's `log-wrapper.sh` example, which records the timestamp, event, tool name and exit code in `~/.claude/hooks.log`.